**Reading a session's threads in Anthropic's beta API**

To see the threads that belong to a session, a client of Anthropic's beta API sends `GET /anthropic/v1/sessions/{session_id}/threads`, the operation named List Session Threads. When only one thread is needed and its `thread_id` is known, the request is `GET /anthropic/v1/sessions/{session_id}/threads/{thread_id}`, which goes by the name Get Session Thread.